**Q: My Ruby app passes a model class as the output format for structured output. How do I see the exact JSON schema that gets sent to the Claude API?**

If you're on Anthropic Ruby SDK (anthropic-sdk-ruby) 2.21.0 or later, call `to_json_schema` on the model class. Version 2.21.0, released 2026-12-14, made the schema sent for a model class exactly what `Model.to_json_schema` returns. That applies when the class is given as `output_config[:format]`, and also when it is given as `output_format`, which is deprecated.

Overrides follow the same rule. If your class defines its own `to_json_schema`, the SDK sends that method's result as returned, so whatever your override produces is the schema in the request.